**If forcing is off the table, how does my PHP app get Claude Opus 5.6 to actually use the weather tool I defined?**

Ask for the call in the prompt. Write the instruction out, for example: "Use the weather tool to look up the forecast before you answer."

The tool choice setting can't do this for you on Claude Opus 5.6. Its type is limited to `auto`, which is the default, or `none`, and any other type can return a 400 error from the Messages API. In PHP and Java the field is `toolChoice`, in C# and Go it's `ToolChoice`, and elsewhere it's `tool_choice`. Leave it unset or use `auto`, and let the prompt request the weather tool.